A customer-feedback summarizer written in TypeScript ran for months with a misspelled login name in `ANTHROPIC_PROFILE`. After the team upgraded the Claude TypeScript SDK from a pre-1.0 release to a current one, the same setup stopped with an error.

`ANTHROPIC_PROFILE` names a profile, a saved login created by the `ant` CLI that SDK clients pick up. In current Claude SDKs, pointing that variable at a profile that doesn't exist is an error, and the SDK does not fall through to another credential. The TypeScript SDK before 1.0 and the PHP SDK before 1.0 skip the missing profile, which is why the typo stayed hidden.

The fix is to compare the variable with the real names, then correct the spelling or create the profile:

```sh
ant profile list
ant auth login --profile feedback
```

The login command creates `feedback` if it doesn't exist.